A repaired harness can meet its zero-mismatch goal even when entries tied to mid-conversation model switches remain. On Claude models with preserved thinking, such as Claude Fable 5.1, the Claude API separately tests whether the earlier conversation is unchanged and whether the current model can read a `thinking` block. Arm 3 of the three-arm eval protocol aims for zero of the first kind, `prefix_binding_mismatch`. The second kind is tallied on its own and is known as model-check entries.